An `apiKeyHelper` script supplies Claude Code's credential, and Claude Code re-runs it when the Anthropic API returns a `401` or `403`, whether directly or through an LLM gateway. The request is then retried with the script's fresh output, within the full retry budget (up to 10 retries). If the script itself fails on the re-run, Claude Code shows "Your apiKeyHelper script is failing" instead.